**Q: Why does agent memory get its own phase in Anthropic's Zero Trust for AI Agents guide? It seems like just another data store.**

Anthropic's guide makes safeguarding agent memory Phase 7 of its agent implementation workflow because attacks on memory last. An attack aimed at a single session is limited to that session. Memory poisoning, in which an attacker corrupts the context that an agent stores, persists across interactions and influences the agent's behavior long after the initial compromise. Memory protection is also meant to stop attackers from extracting sensitive information from memory stores.

The guide says effective protection requires three things: isolation between users and sessions, integrity verification of stored content, and policies governing how long sensitive context persists.